After an automated check on a deck's figures comes back clean, a junior banker wonders whether the numbers are now safe. The ib-check-deck skill, in the Pitch Agent plugin of Anthropic's anthropics/financial-services repository, does not stop at what its extraction script flags. It tells Claude to verify three more things. First, calculations must be correct: totals sum, percentages add up, and growth rates match their endpoints. Second, unit style must be consistent, meaning that the deck picks one of $M or $MM and sticks with it. Third, time periods must be aligned, with FY (fiscal year), LTM (last twelve months) and quarterly figures explicitly labeled.